**The `anthropic-workspace-id` header**

`anthropic-workspace-id` is an optional header on the Claude Messages API's `POST /v1/messages` that selects the Workspace for a request. Its value is a Workspace ID:

```
anthropic-workspace-id: wrkspc_011CZkZaBF1tNoB5wlCeusgy
```

Only credentials that can act on more than one Workspace need it. A credential belonging to one specific Workspace may leave the header out. If such a credential does send it, the ID must match the Workspace that the credential belongs to.